**After adding `set -e`, my hook dies on harmless things like an empty lookup. Can I stick `|| true` on every line?**

Use it only on commands whose result you ignore. A shell `spawn-runner` hook, which starts on-demand runners in Claude Code self-hosted environments (public beta on Team and Enterprise plans), stops at the first non-zero command once `set -e` is on. When the hook acts on a command's result, make the command the condition of an `if`. When the result doesn't matter, append `|| true`. Never append it to the command that submits the workload. If your platform refused the submit, for example because you're over quota, the hook would still exit 0, and the session would wait for a runner nobody started.